Sales are growing at a food distributor, yet its finance chief sees little extra profit on each dollar, and the new private equity owners want options. The value-creation-plan skill in the private-equity plugin of Anthropic's anthropics/financial-services repository lists five margin expansion levers for Claude to consider.

Pricing optimization covers price increases, mix shift and bundling. COGS (cost of goods sold) reduction covers procurement savings, supplier consolidation and automation. OpEx (operating expense) optimization covers overhead reduction, shared services and offshoring. Technology investment covers automation, systems integration and data analytics. Scale leverage is fixed cost leverage as revenue grows.

The finance chief can sort her ideas into these five groups; buying from fewer vendors, for example, falls under supplier consolidation within COGS reduction. The skill maps the levers to an EBITDA bridge, the walk from current to target EBITDA, over the hold period.